**Worked example: a personal folder and a shared reference library in Claude Desktop on 3P**

A team uses Claude Desktop on third-party (3P). Each member drafts in a personal folder, and everyone consults a shared folder of reference material that should stay unchanged. The administrator sets `allowedWorkspaceFolders`, the managed list of attachable roots, to this value:

```json
[{"path": "~/Documents/Claude"}, {"path": "/Volumes/Shared/Reference", "mode": "ro"}]
```

**Reading the entries.** Both are objects, although a plain path string is also valid. `path` is mandatory and includes subfolders. The first entry omits `mode`, so it takes the default, `rw`. The second sets `ro`. The remaining field, `isDefaultSelected`, isn't used here.

**A task in the Claude tab.** The agent edits drafts in `~/Documents/Claude`. It can view and search `/Volumes/Shared/Reference` but can't modify anything there.

**A local Code session.** Claude's file tools respect the read-only mode, but it isn't enforced for shell commands. That holds for all Code sessions other than SSH remote sessions, which have separate rules for read-only folders on the remote host.

**Adding files to a project.** The list leaves out `~/Claude/Projects`. In Claude Desktop 20.24353.0 or later, the app responds by keeping project files in `Claude/Projects` within a listed folder that is in the user's home folder. For this value the location is `~/Documents/Claude/Projects`, and listing `~/Documents` would give the same result. A team member who shares that listed folder with colleagues also lets them read the project's files.